In one kind of assistant turn on the Claude API, dropping blocks before replay is the expected handling and leaves the preserved-thinking check, the verification of replayed thinking, intact. The blocks to drop include unpaired `server_tool_use`, client-side `tool_use`, `redacted_thinking` and `thinking`, and the omission should begin with the very first request that resends the turn. This applies to a turn holding a `fallback` block: only blocks ahead of the final `fallback` are affected, and that block keeps its position.